**Q: We're about to adopt `/code-review` across our team. What habits does Anthropic's Code Review Plugin recommend for getting good results?**

The plugin's README lists five practices. Keep your CLAUDE.md guideline files clear, because that improves compliance checking. Trust the 80+ confidence threshold, under which issues scored below 80 out of 100 are filtered out as likely false positives. Run `/code-review` on all non-trivial pull requests. Treat the agents' findings as a starting point for human review. Finally, when the same patterns keep turning up in reviews, update CLAUDE.md to reflect them.